Snowflake clustering and BigQuery partitioning are examples of performance features particular to one SQL dialect, and Claude is instructed to note such features when writing a query with Anthropic's Data Analyst plugin. Date functions, string functions and window syntax should likewise match the dialect in use. Details of dialect-specific syntax and functions are left to the `sql-queries` skill. The instruction itself appears under dialect-specific optimizations in the plugin's `/write-query` skill.